An agent often learns something partway through a job that its skill instructions do not yet reflect. Folding those lessons into the skill during the work is something Claude Fable 5 does well. A developer who is reworking skills written for older models therefore has two routes: review and trim the older instructions by hand, and let Claude Fable 5 revise skills as it goes, based on the task in front of it.